**Self-test: the lifecycle of a Managed Agents agent (Rust SDK)**

These exercises cover Managed Agents, a beta feature reached in Anthropic's Rust SDK through `client.beta()`.

**Exercise 1.** A nightly batch job processes repositories with the same coding agent. How many times should the agent be created?

*Answer.* Once. An agent persists after creation, and every night's run points to it by its ID.

**Exercise 2.** A team has no agents yet. What is the recommended way to define their agents and environments?

*Answer.* Write them as files kept in version control and sync those files with `ant apply`, a CLI command. Creating them from code is the fallback for cases that require it; then the creation runs during setup and the resulting IDs are saved.

**Exercise 3.** Given an existing `toolset` value and a configured `client`, write the fallback code that creates an agent named "Coding Assistant" on `claude-opus-5-6` and captures its ID.

*Answer.*

```rust
use anthropic::types::beta::agents::AgentCreateParams;

let params = AgentCreateParams::builder()
    .name("Coding Assistant")
    .model("claude-opus-5-6")
    .build()
    .system("You are a helpful coding assistant.")
    .add_tool(toolset);
let agent_id = client.beta().agents().create(params).await?.id;
```

**Exercise 4.** Which settings come before `.build()` in that chain, and which come after?

*Answer.* Name and model go on the builder, ahead of `.build()`. The system prompt, set with `.system(...)`, and the tools, attached with `.add_tool(...)`, follow it.

**Exercise 5.** What should happen to `agent_id` once the setup step finishes?

*Answer.* It should be stored so that the nightly job can load it and reference the existing agent.